A chief operating officer at a logistics firm has approved a dozen small AI trials over the past year. One team summarizes emails, another tidies spreadsheets, and none of it has changed how the company runs. She wants to know where larger results come from.

Chapter 05 of Anthropic's Enterprise AI Transformation Guide, titled "Building an AI-first enterprise: real-world examples from Anthropic," addresses this question. Its argument is that a company trying to move past experimentation toward AI-native operations gets the most dramatic gains by reimagining entire workflows around what AI can do. Isolated use cases, like her scattered trials, are not where the guide locates those gains. The chapter supports the claim with Anthropic's own teams, and it names two conditions behind their examples: teams had the right AI tools and the autonomy to rethink their processes.